**My code tried to download from `results_url` right after canceling a Claude batch and got `null`. Did the cancel fail?**

A `null` there matches the documented cancel response of Claude's Message Batches API, which shows a batch whose cancellation has started but is not finalized:

```json
{
  "id": "msgbatch_013Zva2CMHLNnXjNJJKqJ2EF",
  "type": "message_batch",
  "processing_status": "canceling",
  "request_counts": {
    "processing": 2,
    "succeeded": 0,
    "errored": 0,
    "canceled": 0,
    "expired": 0
  },
  "ended_at": null,
  "created_at": "2024-09-24T18:37:24.100435Z",
  "expires_at": "2024-09-25T18:37:24.100435Z",
  "cancel_initiated_at": "2024-09-24T18:39:03.114875Z",
  "results_url": null
}
```

The timestamp in `cancel_initiated_at` and the `canceling` status show the cancel in progress. In this example `ended_at` and `results_url` are both `null`, 2 requests still count as `processing`, and 0 count as `canceled`. Poll until `processing_status` is `ended`, then retrieve any partial results.